Every Monday, an analyst at a nonprofit tallies how many volunteers attended the previous week's Zoom trainings and how long each stayed. Nothing has to happen live.

The Zoom Reports API suits this work. In the event-subscription guide of the partner-built Zoom plugin for Claude, it appears as a source of historical data, so latency is marked not applicable; its scope is account-level, setup complexity is low, and it is best for batch processing and analytics.

Historical analysis uses only the `zoom-rest-api` skill. The order is to get the meeting, then poll reports after the meeting ends. The guide's example requests the participant list like this:

```javascript
const response = await axios.get(
  `https://api.zoom.us/v2/report/meetings/${meetingId}/participants`,
  { headers: { 'Authorization': `Bearer ${token}` } }
);
```

Because the data exists only once a meeting is over, the guide says this pattern is not suitable for real-time monitoring.